**Q: Is `/claude-api user-profiles` about my own Claude Code account settings?**

No, the "users" here are your end customers, the people who use Claude through a product you built. The subcommand changes your application code to do two things: create user profiles for those customers and attribute requests to them.

```text
/claude-api user-profiles
```

Expect edits to your code, since making those changes is the subcommand's purpose. It is part of the Messages API side of the `claude-api` skill, the Agent Skill that gives Claude reference material for Anthropic's APIs. One condition applies: the subcommand belongs to the skill bundled with the latest version of Claude Code, so update Claude Code first if yours is older.